A hobbyist sailor named Tom has Go code that assembles a tidy weather summary as a string. He is turning it into a tool for Claude for Desktop, and his first attempt simply ends the function with `return result`, which doesn't match what the function is declared to return.

In the Model Context Protocol (MCP) Go SDK, `github.com/modelcontextprotocol/go-sdk/mcp`, the function that carries out a tool's work is called a handler, and it returns `(*mcp.CallToolResult, any, error)`. Text goes inside the first of those values. Tom wraps his string in an `mcp.TextContent`, puts that in the result's `Content` slice, and returns `nil` for the other two values:

```go
return &mcp.CallToolResult{
	Content: []mcp.Content{
		&mcp.TextContent{Text: result},
	},
}, nil, nil
```

Printing the summary with `fmt.Println()` is no substitute. On a STDIO-based server, writing to standard output corrupts the JSON-RPC messages and breaks the server.